# Troubleshooting: Projects or Chats Missing from a Claude Enterprise Organization

**Applies to:** Claude Enterprise plan organizations that have set custom data retention periods, which determine how long Claude stores chats and projects.

**Symptom: a whole project is gone, including its chats and artifacts.**
The project may have reached the end of its retention period. When that happens, the project is deleted together with any chats and artifacts it contained. The period runs from the time the project was last updated, and updates include creating a chat in the project or modifying the project knowledge base. The date to check is the most recent update, not the date the project was created.

**Symptom: data disappeared at an unexpected hour.**
Scheduled deletion takes place at midnight UTC on the scheduled day, which may fall during working hours in other time zones. With a 30-day period, for instance, a conversation last active at 3PM UTC on March 1 is removed at midnight UTC on March 31.

**Symptom: a large amount of older data vanished at once.**
An owner may have modified the retention settings. Any data outside the new period is deleted immediately when the change is saved, without waiting for midnight UTC.

**How to confirm the cause.**
Look in the audit logs. Retention-related actions and changes are tracked there automatically, covering both changes to retention settings and data deletion events.

**Can the data be restored?**
No. Data past its retention period is permanently deleted and cannot be recovered.